Rewriting an earlier message in a Claude API session can lose two things at once: the cached prefix and the model's earlier reasoning. Changes to `system` or `tools` do the same, whereas `tool_choice`, `max_tokens`, `effort` and `cache_control` markers are not examined for this purpose. A harness stays safe by freezing `system` and `tools` and only appending to `messages`. The mechanism that invalidates the reasoning, on the models that run it, is the preserved-thinking check, which ties every thinking block to its originating conversation.